Building a deck, one-pager or prototype that looks polished and matches a company's brand does not require being a designer, Anthropic says. It makes this claim in describing an on-demand webinar, which also teaches the one setup step (importing the company's design system) that keeps outputs within brand guidelines. The product that Anthropic credits with making such work possible for non-designers is Claude Design.